Generating flashcards from a chapter makes a study app's request thread sit and wait for Claude. As a workaround, the developer wrapped the call in a hand-started thread and stored the reply in a shared variable.

The waiting happens because the default Anthropic Java SDK client, the `AnthropicClient` that `AnthropicOkHttpClient.fromEnv()` returns, is synchronous. Adding `async()` to the call switches it to asynchronous execution. The result is then a `CompletableFuture<Message>`, Java's handle for a value that arrives later, in place of a `Message`:

```java
AnthropicClient client = AnthropicOkHttpClient.fromEnv();

MessageCreateParams params = MessageCreateParams.builder()
    .maxTokens(1024L)
    .addUserMessage("Write five flashcards about photosynthesis")
    .model(Model.CLAUDE_OPUS_5_6)
    .build();

CompletableFuture<Message> message = client.async().messages().create(params);
```

The request parameters are built exactly as they are for a synchronous call. The extra thread and the shared variable can be removed, and follow-up work can be chained onto the future with `thenApply`.